**Q: I marked a shared folder read-only in Claude Desktop's workspace list, so nothing Claude does can modify it. Can I count on that?**

Not in Code. In Claude Desktop on 3P (third-party), this `allowedWorkspaceFolders` entry lets Claude view the folder but not change it:

```json
{ "path": "~/Reference", "mode": "ro" }
```

In Code sessions, though, `ro` mostly limits Claude's file tools. On the device, file tools cannot change the folder, but shell commands can. Over SSH or in WSL, file tools are limited in the same way, and shell commands are partly limited only where Claude Code's sandbox runs there. Nothing is enforced on Windows hosts.

Where a folder must not change, use operating system permissions.